`/analyze`, the skill for data questions in Anthropic's Data Analyst plugin, prescribes four elements when Claude presents a full analysis, meaning multi-dimensional exploration, trend analysis or comparison. The response leads with the key finding or insight. Data tables, visualizations or both support it. Methodology and any caveats are noted, and follow-up questions are suggested.